**Q: I assumed `bypassPermissions` overrides everything. Can I still keep Claude away from one of my in-process MCP tools in that mode?**

You can. In the TypeScript Agent SDK, give the tool an `McpServerToolPolicy` entry in the server config's `tools` list with `permission_policy: "always_deny"`:

```typescript
tools: [{ name: "delete_record", permission_policy: "always_deny" as const }]
```

Claude Code then removes the tool from Claude's context in every permission mode, and `bypassPermissions` is included. Watch the versions: the policy list itself needs Agent SDK v0.3.301 or later and Claude Code v2.1.301 or later, while the removal from context needs Claude Code v2.1.324 or later. The policy blocks Claude's calls, but a mod in a plugin you load can still make its own call to the tool without your approval.